**Workato's sales team and deal preparation time**

Workato's own sales team, using Claude connected to business systems through MCP, cut deal preparation time from 3-4 hours to 45 minutes. Anthropic's case study reports this as a 75% reduction. The figure applies to comprehensive customer syntheses that include analysis, strategy, dashboards and demo videos. Research that had required 30 minutes of manual system checks per deal inquiry moved to real time through Claude's access to those systems.